**Q: A few messages ago I mentioned that some of my kids have IEPs and two are English learners. Does the lesson differentiation skill pick that up, or do I have to repeat it?**

You shouldn't need to repeat it. Anthropic's k12-lesson-differentiation skill includes a silent learner needs check that runs every time before generating, even when the scope is already specified. Claude is told to scan the conversation for ELL (English language learner) levels, WIDA levels, IEP goal areas, 504 accommodations or other specific student needs. Anything found goes into the design of the tiers (below, at and above grade level), especially the Below tier. On wording, the skill has Claude write "home language" rather than a specific language unless you name one.